The developer of a print shop's quote-drafting assistant treats settings like light switches: turn one on, and turn it off again if it gets in the way. Next on the list is having Anthropic encrypt the production workspace with the shop's own key.

Attaching a customer-managed key (CMEK), a key held in the organization's own key management service, doesn't behave like a switch. It is permanent, and it changes the workspace in other lasting ways. It can turn on Access Transparency for that workspace, and Access Transparency can't be turned off. On Claude Platform, the workspace can't switch to Legacy ZDR after the key is attached. A key also turns off some features.

Before saving anything, Anthropic recommends reading three parts of its customer-managed encryption keys guide: what changes with a key, what a key covers, and what revoking a key means. The first lists the features a key turns off.